**On my work account, an older Claude Code install failed with "Raw mode is not supported". I was running it in a normal terminal, so what went wrong?**

The cause was the pipe. In Claude Code versions before 2.1.246, `claude install` tried to show a security approval dialog when your organization's server-managed settings included changes that needed approval. That dialog needs a terminal on stdin (standard input). With this command, the installer runs `claude install` from a pipe:

```bash
curl -fsSL https://claude.ai/install.sh | bash
```

Stdin was therefore the pipe and not your terminal, and the install failed with an error containing `Raw mode is not supported`. Version 2.1.246 and later skip the dialog during install, unless the organization's startup configuration waits for the settings fetch, as with `forceRemoteSettingsRefresh`.